**Telling Claude what the columns contain**

How often a column is empty, what range a numeric column spans, and which values appear most in a category column are all details a schema leaves out. So are known problems or special cases in particular tables and columns. Putting this information in the prompt can help Claude write better SQL from natural-language questions. In "Text to SQL with Claude," a guide in the Claude Cookbook dated September 23, 2024, the first group is called column statistics and the second data quality notes.